The inference credential need not be a Claude API key. A self-hosted Claude Managed Agents server can send model calls to Amazon Bedrock, Claude Models on Google Cloud (Google managed), Microsoft Foundry, or your own model gateway. Accordingly, the credential can also be your cloud provider's credential or the token that your gateway accepts. In any of these forms, it authenticates the server's model calls to your inference provider.